A newspaper fact-checker is handling a story that quotes category percentages about AI agents, and he asks who decided which bucket each conversation went into. In Anthropic's May 2026 study of Claude Cowork usage, no human reviewer did. An automated system applied the labels from a 20-category taxonomy, and Anthropic stated that no individual session was read by a human analyst. Anthropic cautioned that any classifier could have errors. It also said that when a session could plausibly fit several categories, the outcome depended on the definitions in the taxonomy, and it pointed to the lack of separate marketing, finance and HR categories as the place where definitions most affect interpretation. The fact-checker can add that the percentages came from automated labels shaped by those definitions.